**Q: I've run agents for a while and want to know exactly where a vault secret can end up. What decides which hosts receive an environment variable credential in the Claude API?**

The required `networking` field decides it. You set it on the `environment_variable` credential at the beta endpoint `POST /v1/vaults/{vault_id}/credentials`, and it has two types.

With `"unrestricted"`, the secret is substituted on any host that the session's Environment network policy permits egress (outbound traffic) to. That policy is then the only boundary on where the secret can reach.

With `"limited"`, the secret is substituted only on requests to the hosts in `allowed_hosts`. Pick this type when a key is meant for one service:

```json
"networking": {
  "type": "limited",
  "allowed_hosts": ["api.example.com"]
}
```